A museum's digital team has built a catalog-cleanup agent on Claude Managed Agents. To supervise a run, the developer juggles three small scripts: one prints what the agent is doing, one sends it a correction, and one answers its requests for permission.

One command in the `ant` CLI covers all three jobs. Version 1.32.0, reported on September 10, 2026, added it:

```
ant beta:sessions connect
```

The command attaches a terminal to a Claude Managed Agents session. Once attached, the developer can follow the session as it runs, send a message such as "keep the original accession numbers," and allow or deny any tool call that is waiting for approval. An installation older than 1.32.0 needs an upgrade first, since that is the release that introduced the command.